When a Claude marketplace plugin shows the Verified developer tier, it comes from a developer whose identity has been verified by Anthropic. One plugin with that tier, filed under the Marketing, APIs and Finances categories, is the LinkedIn Ads auditing plugin built by Automations.app, whose full name is LinkedIn Ads Optimizer – Automations.app.